Months after rolling out a starter set of Claude Code plugins, Yusuf wants every engineer to get one more plugin without having to message each person an install command. The set is a bundle named `backend-standard`, a plugin whose manifest lists other plugins in its `dependencies` array.

Yusuf adds the new plugin to that array and publishes a new version of `backend-standard`. When the marketplace hosting the bundle doesn't auto-update by default, users can turn on auto-update for that marketplace. The next auto-update then moves the bundle to the new version and installs the added dependency. That install requires Claude Code v2.1.319 or later. Users who leave auto-update off can instead run `claude plugin update backend-standard` in a shell and then `/reload-plugins` in an open session.